**When our team is brainstorming in Claude Whiteboards, what can Claude itself do on the board?**

Anthropic's changelog entry for the general availability of Claude Whiteboards names three things. Claude can map out a plan on the shared board. It can take everyone's notes and group them by theme. It can also turn the board into a doc or a deck. For example, a team could fill a board with ideas, have Claude sort those notes by theme, and then ask Claude to convert the board into a deck.